**Returning the output of a finished MCP task to Claude Code**

After the job ends, a Model Context Protocol (MCP) server delivers the tool's output in its reply to `tasks/get`, Claude Code's status request. The output has the same shape as an ordinary `tools/call` result and sits in a top-level `result` object:

```json
"result": {
  "content": [{ "type": "text", "text": "Build succeeded: 212 files, 0 warnings" }]
}
```

Adding `isError: true` inside that object makes Claude Code report the outcome as a failure. For Claude Code to pass this object to Claude, the same reply sets `status` to `completed`.